Context editing has one required beta header on Claude Platform:

```text
context-management-2025-06-27
```

The feature applies server-side clearing strategies to conversation history before the prompt reaches Claude: `clear_tool_uses_20250919` for tool results and `clear_thinking_20251015` for thinking blocks. It is in beta on every model, so a Messages API request to `/v1/messages` that uses `context_management` needs this header.